Sharing sensitive business information with an AI tool calls for data hygiene and privacy safeguards, and small business staff can practice both in "AI Fluency for small businesses" on Claude Academy. When the course turns to responsible handling of customer data, it uses a pairing of two competencies from its 4D Framework. That pairing is named the Delegation-Diligence loop.